**We run on Claude Platform on AWS. How do we delete a used EFS storage destination?**

*A workspace wrote to the bucket for a while, and a colleague at another company said they just deleted theirs.*

You can't. With Enterprise Frontier Safeguards (EFS, beta) customer-owned storage on Claude Platform on AWS, a storage destination can't be deleted once a workspace has used it.

Your colleague may be on Claude Platform, where the rule differs: a destination for an Amazon S3 bucket can be deleted there, but only if Anthropic's records show that the organization uses Claude for internal tools alone.

Whenever the delete isn't available to you, talk to your Anthropic account team before you remove Anthropic's access to the bucket.